After a reorganization, a home-cleaning marketplace added a scheduling agent to its self-hosted Claude Managed Agents server and now wants it included in the automated review that already covers older agents. The developer assumes that he must disable the review and set it up again from scratch.

That detour is unnecessary. Risk detection, the feature doing the review, has a **More actions** (⋯) menu in the console on the server. Clicking **More actions** and then **Select agents** changes which agents are reviewed, so he can bring in the scheduling agent there. The same menu holds **Turn off risk detection**, which serves a different purpose: it stops the checks. He would use it only if the team wanted no more reviews. Turning the feature off on the server as well is a separate change in the settings file.